A new customer support lead was on shift during the company all-hands and has no time to watch the whole video, though she wants its key moments. The video is in Vidcast, one of three kinds of content that the Webex Suite MCP brings into Claude, alongside Webex meetings and messages. The Webex for Claude listing says a user can browse their own videos, find videos shared with them, search across org-wide Vidcasts, and get transcripts or highlights from any video. She can ask Claude for the highlights of the all-hands video, or for its transcript if she wants the full wording. To find training material across the organisation, the listing's sample prompt fits: "Find Vidcast videos about the new product onboarding."